An organization that runs MCP (Model Context Protocol) servers on a private network may want Claude to reach them while its firewall stays closed to inbound traffic and the servers stay off the public internet. The Anthropic feature built for this need is MCP Tunnels. It depends on Cloudflare's Tunnel service for the secure link, and its availability is limited to a private beta.